**Setup is on next sprint's board. Our users write free-form prompts and Claude answers freely. Anything to confirm before we begin with EFS?**

Confirm that your company can offer Enterprise Frontier Safeguards (EFS) for that kind of product. Open-ended prompts from end users with open-ended output make an offering "promptable", and approval to offer EFS to customers doesn't always extend to promptable offerings. Some approved companies can't offer it for them.

If you aren't sure where your company stands, ask Anthropic before you start the one-time setup of terms, bucket and workspaces. Your Anthropic account team is the contact. A company with no account team asks the Anthropic sales team at https://claude.com/contact-sales. Offering EFS for customer traffic is in beta.